**Q: Our support folks drop bug reports into Slack all day, and I end up copying each one into Claude Code by hand. Is there a more direct path from Slack to a fix, and does it work on any plan?**

There is a direct path, but it depends on your plan. Claude Tag is the best option for routing bug reports from Slack to pull requests with Claude Code, and it is available on Team and Enterprise plans. On one of those plans, someone mentions `@Claude` in Slack with a bug report and gets a pull request back. That removes your copying step, because the task gets routed from team chat itself. Check that your organization is on Team or Enterprise before building your process around it.